**Q: Security review question: are plugins held to `allowedEgressHosts` like everything else?**

Not entirely. In Claude Desktop on third-party (3P), `allowedEgressHosts` governs Web Fetch and network activity inside the sandbox, such as `curl` from the agent's shell, but plugins and hooks have exceptions.

Inside Claude's virtual machine, a command-line tool that a plugin adds to the sandbox can also reach the hosts that its plugin declares, whatever the list holds. Leaving those hosts off the list doesn't close them to that tool.

Outside Claude's virtual machine, the list doesn't limit command hooks or the language servers that plugins add. Claude Code starts both of these outside its sandbox, so the allowlist doesn't apply to their traffic.